Learning whether a change was safe once meant waiting until the next morning for a team at one large enterprise customer. After analysis time fell from 14 hours to 18 minutes, the answer came within minutes. This result applies to that single customer and is reported in the case study on CircleCI, the company that built the agent Chunk with Claude.